**HTTP 400 when updating an archived memory store**

An archived memory store cannot be edited through the Claude API's beta Update a Memory Store endpoint: an attempt to do so returns HTTP status 400. A developer who sees that status on an update can check whether the target store, a named container for agent memories, has been archived. The target is chosen by an ID beginning with `memstore_`, which goes in the URL `/v1/memory_stores/{memory_store_id}` as the `memory_store_id` path parameter.